Seeing why an agent turn ended with the stop reason `requires_action` is a job for a session trace, and the platform decides whether such tracing is listed. Developers on Microsoft Foundry, Claude Models on Google Cloud (Google managed), Amazon Bedrock or Amazon Bedrock (bedrock-runtime) find an entry for the Messages API alone. Developers on Claude Models on Google Cloud (Anthropic managed), Claude Platform on AWS or the Claude API also find "Available" for agent sessions. The feature in question is OpenTelemetry tracing of Claude's Managed Agents.